**`copy` and `generateIds` in Google Drive API v3**

`POST /files/{fileId}/copy` copies a file, and it works on Google Workspace files too. The body is a File resource for the copy, usually giving `name` and `parents[]`. `GET /files/generateIds` pre-allocates file IDs for later create calls and takes the parameters `count`, `space` and `type`. Both appear in the google-drive-api skill's endpoint reference in anthropics/claude-tag-plugins.

```
POST /files/{fileId}/copy
GET /files/generateIds
```